**Q: What do I see once crm-autopilot finishes logging a call?**

In the log-call example for the crm-autopilot skill, part of Anthropic's small-business plugin, the last step is a short report. It states the deal the call was logged to, the call's title, duration and time, and any newly created contact with its association to the deal. A notice that the call body is a placeholder follows, and a reference to the deal in HubSpot closes it. With the example's sample data, it reads:

> Logged call activity to Acme Q2 Expansion:
> *"Acme — technical deep dive" (30 min, 10:00am)*
> Created new contact: Ben Rivera (ben.rivera@acme.com) — associated to the deal.
> Call body is a placeholder — add your notes if you want them on the deal timeline.
> [HubSpot: Acme Q2 Expansion]